Members of a beekeeping cooperative keep mistyping the address of the hive-records MCP server that their volunteer developer, Ingrid, asks them to enter in Claude. The server isn't in Anthropic's directory, so each member adds it by URL as a custom connector.

A custom connector install link removes the typing by prefilling Claude's **Add custom connector** dialog:

```text
https://claude.ai/customize/connectors?modal=add-custom-connector&connectorName=NAME&connectorUrl=ENCODED_URL
```

It takes three query parameters. `modal` must be `add-custom-connector`. `connectorName` is the display name the user sees. `connectorUrl` is the MCP server URL, percent-encoded. For a server at `https://mcp.example.com/` named Example, the link is:

```text
https://claude.ai/customize/connectors?modal=add-custom-connector&connectorName=Example&connectorUrl=https%3A%2F%2Fmcp.example.com%2F
```

Ingrid substitutes her own name and encoded address and shares the result. The link only fills in the form, so each member still reviews the values and confirms before anything is added.